**Secrets and Claude Code's project context file**

API keys, credentials, database connection strings, detailed security vulnerability information and other sensitive information do not belong in the file that gives Claude Code its project context, according to Anthropic's November 25, 2025 guide. Committing that file to version control makes the warning stronger still. Anthropic's reasoning is that the contents join Claude's system prompt, so they should be written as if they might be shared publicly. The file covered by this advice is CLAUDE.md.